Trying prompts in the Claude Console playground produces API usage that is tied to no API key, and the same was true of its predecessor, the legacy Anthropic Workbench. An organization that groups its usage report by API key will see no key ID for this activity. The legacy Usage and Cost API, supported for Claude Console organizations, represents it with `api_key_id` set to `null`.